**Q: New to protocol writing here. Once a study has been suspended, can it ever start back up? I'm using the template that comes with the clinical-trial-protocol skill in anthropics/healthcare.**

A: It can, under conditions given in the example text of Section 10.1.2, Study Discontinuation and Closure, in FDA-Clinical-Protocol-Template.md. The wording is: "Study may resume once concerns about safety, protocol compliance, and data quality are addressed, and satisfy the sponsor, IRB and/or Food and Drug Administration (FDA)." IRB stands for Institutional Review Board. Three kinds of concern must therefore be addressed, namely safety, compliance with the protocol and quality of the data, to the satisfaction of the sponsor, the IRB and/or the FDA. As example text, it is meant to be customized for your trial as needed.